A C# desktop application for warehouse supervisors needs Claude to rephrase incident notes. The company's IT department hands out a token for Amazon Bedrock and does not issue AWS key pairs to application teams, so the developer must authenticate with that one string.

Bedrock accepts a bearer token as an alternative to AWS credentials, and Anthropic's C# SDK has a credentials type for it in the `Anthropic.Bedrock` namespace. The developer fills `AnthropicBedrockApiTokenCredentials` with `BearerToken` and `Region`, then passes it to `AnthropicBedrockClient`, the client for the `bedrock-runtime` endpoint:

```csharp
using Anthropic.Bedrock;
using Anthropic.Models.Messages;

var client = new AnthropicBedrockClient(
    new AnthropicBedrockApiTokenCredentials
    {
        BearerToken = "your-bearer-token",
        Region = "us-west-2",
    }
);

var response = await client.Messages.Create(new MessageCreateParams
{
    Model = "us.anthropic.claude-opus-4-6-v1",
    MaxTokens = 1024,
    Messages = [new() { Role = Role.User, Content = "Rephrase: pallet fell in aisle 4." }],
});
```

Claude Opus 4.6 doesn't support API version `2026-10-21` on Bedrock, so this request needs the last major SDK version before it.